Less access, not more, can result from explicitly allowing a host in a Claude Tag Bundle. Picture a channel whose environment, the sandbox where Claude works, already reaches `status.example.com`. After an administrator adds a default allow domain entry for it, `POST` requests can be refused and client certificates can break. The safeguard for methods and ports is to name each needed one in the entry's match fields. This applies to the beta Claude Tag API, which only Claude Enterprise organizations can use.